**Q: Our network logs show an `X-Stainless-Timeout` header on requests from the Anthropic TypeScript SDK after an upgrade. Does that mean client timeouts are a new feature?**

The header is newer than the timeout setting. The Anthropic TypeScript SDK (`anthropic-sdk-typescript`) began sending `X-Stainless-Timeout` in version 0.37.0, released on 2025-02-24, so an upgrade from an earlier version to 0.37.0 or later would account for it appearing in your logs.

Setting a default timeout for a client dates from much earlier: version 0.6.1, released on 2023-08-23, allowed it. That same 0.6.1 release also exported the `RequestOptions` type. About eighteen months passed between the default timeout option and the header.